The prospect with the highest total score appears first, because the spreadsheet is sorted by that column in descending order. Its header row is frozen, and scores are stored as numbers rather than as text. Next to Total score are three columns on a 0–10 scale, for Fit, Signal and Reachability. These rules for the XLSX prospect list are what the lead-finder skill's output template, in Anthropic's Small Business plugin, tells Claude to follow.